**When one tool's output feeds the next step**

Some tasks need the result of one tool before the next can run, such as calculating a date and then setting a reminder for it. In the Python example from Claude Academy's Vertex AI course, Claude received the result of `add_duration_to_datetime` and replied with a new message holding text and a second tool use block (a request to run a tool), this time for `set_reminder`. Linking requests across messages this way to finish a complex task is called chaining tool calls.